Safety Cases that name one customer's user profile can also list messages from other customers of the same platform. For that reason a platform offering Enterprise Frontier Safeguards (EFS) trims a Safety Case before showing it to the named customer, keeping only the messages it sent with that customer's user profile. To decide whom a given message belongs to, the platform looks up the message ID in its own log of message IDs.